**Caching prompt parts that change at different rates**

Parts of a Claude API prompt can change on different schedules: an agent's system prompt may repeat on every call while its newest turn is different each time. Marking several stopping points means a change late in the prompt still leaves the earlier portions readable from the cache. As many as four such points can be set by hand, each by adding `"cache_control": {"type": "ephemeral"}` to a content block, and each closes off a cacheable prefix (the repeating start of the prompt). These hand-placed prompt caching markers are explicit cache breakpoints.